Anyone writing a loop for Claude's `computer_toolset_20260801` toolset has a two-sided rule to follow when returning results. A `tool_result` answering a member call has to repeat the `toolset_name` found on the matching `tool_use`, while a result for an ordinary tool has to leave the field off. Interrupted turns are no exception in the computer-use-best-practices demo from anthropics/claude-quickstarts: the `[interrupted by user]` results generated after Ctrl-C are stamped too. The demo handles all of this in `_tool_result_block`.